**What can I log from a failed Claude API call in Python?**

When the API returns an error response, the latest Python SDK's `anthropic.APIStatusError` gives you six attributes. `status_code` holds the HTTP status. `type` maps to `error.type` in the response, and `api_message` maps to `error.message`. `error_code` carries `error.details.error_code` if the response has one, while `details` carries the whole `error.details` value if present. Finally, `request_id` is the response's `request_id`.

```python
try:
    client.messages.create(
        model="claude-opus-5-6",
        max_tokens=1024,
        messages=[{"role": "user", "content": "Hello, Claude"}],
    )
except anthropic.APIStatusError as e:
    print(e.status_code, e.type, e.api_message)
    print(e.error_code, e.details, e.request_id)
```

Not every error includes a code or details, so write logging that doesn't depend on those two being filled in.